OAuth that fails for an MCP server behind a Claude Platform MCP tunnel (research preview) may have a network cause. Ask whether Anthropic's back end can get to the discovery endpoints, `/register` and `/token` on your authorization server. If it is turned away because of its address, the culprit is the server's source-IP allowlist. You then have a choice between adding Anthropic's egress ranges to that allowlist and carrying those backend-to-backend requests over the tunnel.